**Do prompts written for Claude Opus 5.5 need another look on Claude Opus 5.6? Also, its project time estimates seem way off for my human team.**

A review is worthwhile, because several behaviors shift relative to Claude Opus 5.5. Claude Opus 5.6 writes more concisely. On research tasks it can read more. It can also begin making tool calls without first laying out a plan. Check whether your prompts and application depend on any of the older habits.

The estimates have a specific cause: Claude Opus 5.6 usually assumes that it will be the one doing the work. When people will carry it out, state that in the prompt. The guide Prompting Claude Opus 5.6 covers how to steer these behaviors.